**Revoked CA fingerprint under Certificates on the correct MCP tunnel**

**Certificates** on a Claude Enterprise MCP tunnel's page is where an Owner (Owner or Primary Owner) may find an install's certificate authority (CA) fingerprint revoked. If that happens on the correct tunnel while you deploy a corrected domain or ID with a setup-issued server certificate, replace the CA that setup created right away. Record the old fingerprint, and use it later to compare CA fingerprints and to revoke credentials on the wrong tunnel. Research preview tunnels need release 3.0.0 or later.